**Model ID translation on a self-hosted server**

Model ID translation is how a self-hosted Claude Managed Agents server adapts the model that an agent names to the provider in use. The agent gives a Claude API ID, `claude-opus-5-6` for example, and the server converts it, so the definition needs no edits under any provider that serves the model. Two cautions apply. A model released after your server's version might have to be added to the server's settings. Some tools and agent settings vary by provider, so review feature support before you select one.